The owner of a dental supplies shop is tempted to link an AI assistant to his accounts, yet one worry holds him back. He imagines a badly worded request deleting an invoice, altering an entry or sending a payment to a supplier by mistake.

With the Pennylane connector for Claude, those outcomes are ruled out. The connector can't create, modify or delete data in Pennylane, and it can't move money. Its access is read-only, and the names of the tools it lists all begin with "get" or "list", such as get_supplier_invoice and list_supplier_payments. The shop owner can therefore ask Claude about a supplier invoice or about past payments. Correcting that invoice or paying the supplier is something he has to do outside the connector.